**Why does the self-hosted Claude Managed Agents move to Agent Sandbox `v1beta1` end with owner references, and how do I update them?**

Step 6 exists so that deleting a sandbox doesn't leave its volumes and Secrets behind. The loop finds persistent volume claims, Secrets, pods, and Services whose first owner reference still names `agents.x-k8s.io/v1alpha1`, and changes it to `agents.x-k8s.io/v1beta1`:

```bash
for object in $(kubectl -n cma get pvc,secrets,pods,services -o jsonpath='{range .items[?(@.metadata.ownerReferences[0].apiVersion=="agents.x-k8s.io/v1alpha1")]}{.kind}/{.metadata.name} {end}'); do
  kubectl -n cma patch "$object" --type=json -p '[{"op":"replace","path":"/metadata/ownerReferences/0/apiVersion","value":"agents.x-k8s.io/v1beta1"}]'
done
```

Run it once for each environment's namespace on your GKE cluster, replacing `cma` in both commands.